**Troubleshooting MCP servers in Claude Code after the September 2026 releases**

MCP servers supply tools to Claude Code, and they can also offer skills and prompts. Versions 2.1.282 (September 24, 2026) and 2.1.283 (September 25, 2026) changed several related behaviors, so begin by checking the installed version:

```
claude --version
```

*A server's tools work, but it lists no skills or prompts.* Look at the name the server is configured under. Version 2.1.282 made servers named `anthropic-skills` or `claude-ai` list no skills or prompts while their tools kept working, and the remedy was to rename the server in the MCP configuration. Version 2.1.283 reverted the reservation of `claude-ai`, so skills and prompts from a server with that name loaded again. That reversal covered only `claude-ai`.

*A tool may be blocked by the organization.* Open the tool list in `/mcp`. Version 2.1.283 put a warning icon on tools that the organization blocked. The same update fit more tools on screen and let the list scroll with the page keys and the mouse.

*Bash or Read needs an image that an MCP tool returned.* Version 2.1.283 began also saving such images to a file, which Bash, Read and other tools could open. An older installation predates that improvement.

*`claude --chrome` is blocked where an exclusive `managed-mcp.json` is in place.* Version 2.1.282 added the managed setting `allowClaudeInChromeWithManagedMcp`, which lets `claude --chrome` run alongside that exclusive file. From that release, the error shown when Chrome was blocked named the setting. It belongs in managed settings, so the request goes to whoever administers them.